A `400 Bad Request` response, or an `Unsupported protocol version` error, is what a dual-version Model Context Protocol (MCP) client gets over HTTP when it tries a new-style request against a server that knows only the older, handshake-based version. Any new-version request can serve as the attempt, such as `tools/list` carrying the MCP Protocol Version header. After the error, the client performs initialization and uses the old version for later requests. This fallback for HTTP comes from SEP-2575, "Make MCP Stateless" (created 2025-06-18, status Final), and the current MCP specification governs anything changed since.